A fund administrator has three exchange accounts to bring into Tres Finance and worries that starting on the second will wipe what she entered for the first. The tres-wallets-upload skill, from the TRES Finance plugin for Claude Code, keeps her earlier work in a pending queue.

In step EX-4, after credentials for an exchange are collected, Claude is told to parse and store the account data in that queue, confirm the addition, and display the running list:

```
Queued accounts:
1. My Binance Account (BINANCE_EXCHANGE)
```

Claude then asks: "Would you like to **add another exchange** or **proceed to upload**?" Choosing to add another loops back to step EX-1, where an exchange is selected, and the queued accounts are preserved. Choosing to proceed leads to step EX-5, the final review. She can repeat the loop until all three accounts are listed.